**Exclusion Criteria Compared with Lifestyle Considerations**

The NIH-FDA template for Phase 2 and 3 clinical trial protocols, included in the clinical-trial-protocol skill of Anthropic's anthropics/healthcare repository, separates who is ineligible (Section 5.2) from what participants are asked to restrict during the study (Section 5.3).

| | 5.2 Exclusion Criteria | 5.3 Lifestyle Considerations |
|---|---|---|
| Content | Characteristics that make an individual ineligible | Lifestyle and diet restrictions, plus considerations for household contacts |
| Timing | Met at baseline | Any part of the study |
| Form | A statement that anyone meeting any criterion is excluded, then a list of each criterion | A description, or a note that it is not applicable |

The customizable example list for 5.2 has eight items: current use of disallowed concomitant medications; presence of specific devices such as a cardiac pacemaker; pregnancy or lactation; known allergic reactions to components of the study intervention; febrile illness; treatment with another investigational drug or other intervention; current smoking or tobacco use; and any physical or psychological condition, diagnosis or physical exam finding that precludes participation. The febrile illness, investigational treatment and tobacco items each carry a time frame for the writer to specify.

Topics suggested for 5.3 include food and drink restrictions, meal timing relative to dosing, caffeine, alcohol or tobacco intake, and activity limits.

Tobacco shows the difference, because it appears in both sets of example text. In 5.2 it makes a person ineligible. In 5.3, tobacco users are told that nicotine-containing products, nicotine patches included, are not permitted while they are in the clinical unit. The 5.3 examples also ask participants to avoid strenuous exercise for a specified number of hours before each blood collection for clinical laboratory tests, with light recreation such as reading or television allowed, and to minimize interactions with household contacts who may be immunocompromised.